An agent in Claude Managed Agents (beta) carries its own model, prompt, and tools. None of those three settings belongs to the environment, which determines where tools and code run. As a result, one definition serves both options unchanged: a cloud environment, whose sandbox Anthropic runs, and a self-hosted sandbox on infrastructure you operate.